A systems administrator prepares workstations where helper tools are installed in a custom directory that isn't on `PATH`. She wants Claude Code's isolated commands to work with the team's own build of the search tool ripgrep and with the `socat` binary kept in that directory.

Claude Code's sandbox, which isolates Bash commands from the filesystem and network on macOS, Linux and WSL2, has a setting for each binary, and their scopes differ. `sandbox.ripgrep` uses your own ripgrep binary inside the sandbox. It can go in user settings (`~/.claude/settings.json`) or managed settings. `sandbox.socatPath` points the sandbox proxy at a `socat` binary outside `PATH`, and it can go only in managed settings, the settings an organization deploys.

Neither key belongs in `.claude/settings.json` or `.claude/settings.local.json`. A developer can pick a ripgrep binary personally, while the `socat` location has to come from the administrator.